**On Amazon Bedrock my fallback credit error ends in "this account". Is that a separate error?**

*I match on "does not belong to this organization" in my handler for Claude refusal retries, but on Bedrock the text ends differently and my match misses it.*

It's the same wrong-organization error with platform-specific wording. On Amazon Bedrock and on Claude Models on Google Cloud (Google managed), the `fallback_credit_token:` message ends with `this account` where it would otherwise end with `this organization`. On those platforms, the token for fallback credit (the beta that avoids paying twice to cache a refused conversation on retry) is bound to your caller identity, and there are no workspaces. Make your handler accept both endings and apply one fix: send the retry with the same credentials as the refused request.